Server-Side Request Forgery (SSRF) is the risk that Model Context Protocol (MCP) authorization, version 2026-07-28, names under authorization server abuse protection. It concerns authorization servers that fetch Client ID Metadata Documents, and those servers SHOULD consider SSRF risks. The requirement level is SHOULD, not MUST. The attacks are described in the part of the OAuth Client ID Metadata Document specification titled "Server Side Request Forgery (SSRF) Attacks."